Choosing a model for high output speed through the Claude API's Messages API comes down to a short list. Three models, Claude Opus 5.5, Claude Mythos 5.2 and Claude Fable 5.2, have full availability of the faster inference configuration. Claude Opus 5 offers it too, but only as a research preview. This configuration is fast mode, requested with `speed: "fast"`.